The Zoom Phone preflight runbook, from the partner-built Zoom plugin in Anthropic's knowledge-work-plugins repository, ends its fast decision tree with an entry on URI launch, one of the three integration surfaces it covers. The entry reads, "URI click does nothing -> unsupported platform/client state, or wrong scheme." The runbook's earlier surface check for URI launch asks for a supported scheme and a signed-in client.